**Q: My laptop shell always has `ANTHROPIC_API_KEY` exported. Does that matter when I bring self-hosted Claude Managed Agents back up on Docker Compose after a database restore?**

Yes. Compose passes `ANTHROPIC_API_KEY`, `ANTHROPIC_AUTH_TOKEN` and `ANTHROPIC_BASE_URL` to the `cma-server` service, so work from a terminal where none of the three is set. If you exported `COMPOSE_FILE` for the stack, export it in that terminal too.

Start just `cma-server`, not the whole stack, so that sandboxes stay down until you have paused agents again. Deployments that use `docker-compose.scale.yml` also start the load balancer, `lb`.

One check comes before any of this. If you replaced the server API key, set `CMA_SERVER__API_KEY` to the new key in the `.env` file of the release you are starting. Skip that, and the old key works again.